`instructions` is the optional custom text for on-demand compaction, the Claude API beta `compact-2026-09-04` that summarizes a conversation on request. Supplying it swaps out the server's summarization prompt completely, and nothing from the default is retained. The custom text therefore has to state on its own that the output should be text only, with no tool call. Leaving the value blank has the same effect as omitting it.